**How Claude reaches a protected service without reading its key**

When Claude in a Slack channel needs a billing service that requires an API key, the key can stay hidden from Claude. You list the hosts, such as `billing.example.com`, and Agent Proxy attaches the secret to the requests Claude sends there. Keep the secret's permissions to what Claude needs, because every person able to work with Claude where the bundle applies can make Claude use it. The stored item is called a credential, it lives in a Claude Tag bundle, and the beta Claude Tag API (Claude Enterprise plan) can add it.